**Could I pin an inference geography on just one subagent and leave the rest unpinned?**

That combination is rejected. Claude Managed Agents (beta) treats inference geography in a multiagent setup as all or nothing. The pin is the `inference_geo` value in the `model` of an agent definition, and only two arrangements are valid: the lead and every listed agent set the same value, or none of them sets one.

"Every listed agent" covers both `subagents.predefined_agents` and `workflows.predefined_agents`, so an agent used only in workflows counts as well. A mismatch in either list produces a 400 validation error. The check runs at two moments: when the agent is saved, and when an override at session creation changes any of the pins.